Four columns on a beekeeping-supply shop's monitoring sheet went blank once its chatbot, built on the OpenAI Python SDK, was pointed at `claude-opus-5-6`. A small script copies response headers into that sheet by name.

The chatbot now runs on OpenAI SDK compatibility, Anthropic's layer that lets an official OpenAI SDK call the Claude API at `https://api.anthropic.com/v1/`, chiefly for testing and comparing models. That layer does not return these four OpenAI headers:

- `x-ratelimit-limit-requests`
- `x-ratelimit-limit-tokens`
- `openai-version`
- `openai-processing-ms`

Two of the columns can be refilled by renaming the lookup: the request limit arrives in `x-ratelimit-requests` and the token limit in `x-ratelimit-tokens`. The script should stop expecting `openai-version` and `openai-processing-ms`, and those two columns can be removed. The difference matters only to code that handles HTTP headers directly, as this script does.